# Decision guide: which activity shows an artifact reaching people outside the organization?

Three records in the Claude Compliance API activity feed (`GET /v1/compliance/activities`) each answer a different question about artifacts and people from other organizations. Choose by the question being asked.

**"Did an admin make an exception for link sharing?"** Look for `claude_artifact_external_sharing_permission_updated`. It appears when an organization admin lets a single artifact be shared outside the organization by link while the organization-wide external sharing setting is off, and again when an admin takes that permission back. `claude_artifact_id` names the artifact, and `action` is `allowed`, `revoked` or `unspecified`. The record concerns the admin's permission, so it names no outside person who used the link.

**"Did an invited outsider gain access?"** Look for `claude_artifact_invite_accepted`. It means that someone outside the organization signed in with a verified account, accepted an invitation, and can now open the artifact. The record is kept in the artifact owner's organization. Use `invitee_user_id` to identify who accepted. The record also holds `claude_artifact_id`, `claude_artifact_invite_id` and `invitee_email`. If the invitation was accepted with an account that has a different address, `invitee_email` is a placeholder ending in `@accepted-by-link.invalid`.

**"Did an outsider export content?"** Look for `claude_artifact_exported` and check `actor_outside_organization`. The value is true when the exporting person, such as an email invitee, belongs to an organization other than the artifact owner's, which is where the activity is recorded. The field is always present on these records. Some exports by an artifact's code are not recorded, so the export records are not a complete list.

All three types carry `claude_artifact_id`, which lets one artifact's records be grouped together.